# Study notes: sorting a personal Claude account into "moves," "depends," and "stays"

When a personal Claude account migrates into a Team or Enterprise organization, its contents fall into three groups. The items below are a sample from each.

**Moves**
- Chats move, together with the artifacts within them.
- Uploaded files and attachments move.
- Your instructions for Claude move.
- Project sync configurations move. These record which Drive folders and repositories a project syncs.

**Depends on a condition**
- Size matters for chats. Any that are too large to move are left behind, the last screen before confirming says how many, and the remaining chats still move.
- Date and organization settings matter for Claude Design. Systems and projects migrated since August 14, 2026 move, while those migrated earlier don't. An organization with Claude Design turned off doesn't receive them. If it simply hasn't been turned on yet, they move and become visible when it is.

**Stays behind**
- Personal Finance isn't available on Team and Enterprise plans. Unlink your banks before the move.
- Cowork tasks that run only on your computer each carry a banner saying so. They and the folders you've connected remain on the computer without moving, so copy anything you want to keep.
- Claude Code cloud sessions don't move, whether they come from the web, scheduled tasks, or mobile.

**Check yourself.** Does a very large chat block the migration of your other chats? It doesn't, since only the oversized ones are left out. Do Claude Design projects move today into an organization that hasn't yet turned Claude Design on? They do, and they appear after it's turned on.